Five steps make up the intake for a vague Zoom Video SDK problem report:

1. Platform and UI choice
2. Session basics
3. Auth (signature/JWT)
4. Symptom bucket, meaning the category the failure falls into
5. Logs plus minimal reproduction steps

This sequence comes from "Video SDK Triage Intake (What to Ask First)", a reference in the video-sdk skill of the partner-built Zoom plugin for Claude.